Switching a pipeline from time-range queries to a stored cursor, or the reverse, changes nothing about the records it gets from the Compliance API Activity Feed on Claude Platform. The `Activity` objects come back the same, and pages remain capped at a `limit` of 5,000, with the feed's other constraints applying equally. What changes is the bookkeeping on the client side, meaning the state kept from one call to the next. The two approaches being compared are called window polling and cursor-driven incremental reads.